**Inference hooks request body size**

Inference hooks transcripts are sent untruncated, so long conversations with large attachments create large request bodies for the AI security server. The model's context window keeps bodies under about 10 MB in practice, but the protocol allows up to 64 MiB. Common defaults are much smaller: nginx `client_max_body_size` is 1 MB and Express `express.json()` is 100 kB. A rejected body counts as a webhook failure. Under **Allow the request** failure handling, an oversized prompt would therefore reach the model uninspected. Inference hooks are available only to Claude Enterprise organizations.